A developer whose Claude API application changes instructions or tools partway through a conversation should know that preserved-thinking models, such as Claude Mythos 5.1, treat a rewritten top-level `system` prompt or altered `tools` list as an edit that invalidates `thinking` blocks. The names to look up for such changes are `tool_addition` and `tool_removal`, `clear_at`, and messages carrying `role: "system"`. All of them fall under the feature called mid-conversation system messages and tool changes.